**Am I right that IG Group rolled Claude out in stages with a specific adoption target, rather than switching it on for everyone at once?**

Yes. Anthropic's case study describes IG Group, the online trading and financial services company, using a phased implementation plan that ran from December to April. The plan combined tiered training programs with specific adoption targets, and the goal was at least 60% adoption across the organization. The team designed the rollout this way to maximize adoption and impact. The 60% figure is the target that IG Group set for itself in the plan.